To stop Claude from editing `acme/payroll-ui`, an HR software developer attached a Bundle that grants only read-only access and removed the repository from another Bundle's write list. Claude still made changes from the Slack channel.

Read-only access in one Bundle doesn't cancel write access from another. In Claude Tag, a Bundle grants access in the Slack channels or workspaces it is attached to, and a session can write to a repository when any one of its Bundles allows it. That includes Bundles that Claude Tag manages, such as a channel's own Bundle. The developer needs to check every Bundle that applies to the session, using Get Bundle Repositories in the Claude Tag API (beta, Claude Enterprise organizations only) to view the lists. A session that is already running also keeps whatever it copied from the repository before the removal.